# Help desk thread: "Settings calls fail every time"

**Developer:** Our Claude Compliance API integration gets a 403 on each call to `GET /v1/compliance/organizations/{organization_id}/settings`. The type is `permission_error`, and the message reads:

```text
Missing required scopes. Got: ['read:compliance_org_settings'] Needed one of: ['read:compliance_org_data', 'read:org_audit']
```

The scope has "settings" in its name. Why is it refused?

**Platform team:** `read:compliance_org_settings` is retired. It authorizes no request and cannot be picked when a key is created. The settings endpoint takes `read:compliance_org_data`, like the other organization endpoints, so a key holding only the retired scope fails on every attempt.

**Developer:** Can you add the scope to our key?

**Platform team:** No, the scopes of a Compliance Access Key are fixed at creation. Work in this order:

1. Create a Compliance Access Key with `read:compliance_org_data` selected.
2. Update the integration to send the new key.
3. Delete the old key.

Any of your keys that already carry `read:compliance_org_data` can stay as they are.

**Developer:** A colleague's script has a similar 403 on the group-members endpoint, asking for `read:compliance_user_data`. Same cause?

**Platform team:** That scope is current, so check the key's prefix. With `sk-ant-api01-...`, it is a Compliance Access Key that was made without the scope. With `sk-ant-admin01-...`, it is a Console Admin API key, and one created on the Admin keys page in the Claude Console cannot hold `read:compliance_user_data`. Those same two causes commonly explain this error on chats, messages, files, artifacts, projects, sessions, organization users and user preferences.